**Code review: extracting IDs from Claude Tag Activity Feed events**

This Python helper processes events for Claude Tag, whose API is in beta for Claude Enterprise organizations only. The author's own code supplies `name`, the event name, and `fields`, a dictionary of the event's fields.

```python
def extract(name, fields):
    agent = fields.get("agent_id")
    bundle = fields.get("profile_id")
    credential = fields.get("credential_id")
    return agent, bundle, credential
```

**Agent lookup.** The agent is the Slack channel or workspace. Reading `agent_id` works for `ccr_agent_created`, `ccr_agent_updated`, and `ccr_agent_deleted`, but `ccr_agent_proxy_profile_bound` and `ccr_agent_proxy_profile_unbound` put it in `scope_id`. Add a branch for those two.

**Bundle lookup.** Keep `.get` here. The `ccr_agent_proxy_` events hold the Claude Tag Bundle's `id` in `profile_id`, except for some replaced secrets.

**Credential events.** The `credential_id` field is right for `ccr_agent_proxy_credential_created`, `ccr_agent_proxy_credential_updated`, and `ccr_agent_proxy_credential_deleted`. On `ccr_agent_proxy_credential_rotated` it is the ID after the change, so also return `previous_credential_id`, the ID before it.

**Rule events.** A rule is a domain entry or the hosts and paths that get a credential, and the helper ignores the fields for it:

* `ccr_agent_proxy_rule_created` marks an added domain entry or credential, and `ccr_agent_proxy_rule_updated` marks a changed domain entry or a credential's changed hosts or paths. For a credential, both use `injected_credential_id`.
* `ccr_agent_proxy_rule_deleted` marks a deleted domain entry or credential. A credential deleted with the API appears in `cascade_trigger_credential_id`.
* A domain entry's `id` is in `rule_id`, and `injected_credential_id` stays unset.

**Counting.** Callers that count changes should expect a credential event plus a rule event when a credential is added, is deleted, or has its hosts changed.